A founder of a three-person design agency has a list of companies he would like as clients, but he knows little about them, has no contact details, and dreads writing a dozen first emails. He wonders whether one setup can cover all three jobs.

According to its listing in the Claude marketplace, Clay in Claude does those three things: it researches target accounts, surfaces verified, enriched contact info, and drafts personalized outreach. The listing names what it draws on for this work: Clay's contact databases, its enrichment providers and its AI agents. All of it takes place within Claude, so the founder can ask about a company on his list, request contact info for people there, and then have a tailored message drafted in the same conversation.